**Replacing a fake status ticker in a research tool**

A market-research product has Claude work through long tasks while analysts wait. To fill the silence, the developer built a ticker that rotates canned messages such as "Still working." Analysts have noticed that the messages have no connection to the task.

Claude Platform has a thinking-related feature called progress updates. They are delivered as blocks in the response, and those blocks can be streamed, so an interface can show them as they arrive. Whether progress updates are written depends on the model.

The developer first confirms that the Claude model behind the product is one that writes progress updates. She then extends her streaming handler to recognize the progress update blocks and feeds them into the ticker. For a model that does not write them, the interface still needs its own waiting state.